`model` is an optional string field in the YAML frontmatter of a Claude Code slash command, the metadata block between `---` lines at the top of the command file. It specifies which Claude model executes the command. The plugin-dev frontmatter reference lists its values as `sonnet`, `opus` and `haiku`. When the field is omitted, the command inherits its model from the conversation.

```yaml
model: sonnet
```